For several months, an operations manager at an investment firm has let an AI agent handle a narrow slice of her team's work. Now she faces three questions: whether to hand it more, which of the available models to use, and what to do when a newer one is released. According to Anthropic's guide "The AI investment firm," evals answer all three. Evals are scored tests, built from the team's real work, that measure an agent against a human baseline or a desired output. The guide says that they show when an agent can be trusted with more and which model should run a task. When a new model comes out, the same evals show whether it's ready to adopt, so she can rerun the tests that her team already built.